Streaming input is one of the ways the Claude Agent SDK lets an application get user input beyond approvals and clarifying questions. It is the feature to use for interrupting the agent mid-task. With it, an application can send a cancel signal or change direction while Claude is still working on the task.